Quick access to structured internal data, needed to inform a conversation with Claude, is the situation that one Claude marketplace listing singles out as the best fit for its product. That product is the Airtable connector, also called Airtable for Claude. The listing calls the connector ideal at any time a user has this need, in keeping with its tagline, "Bring your structured data to Claude".